Midway through setup, a professor running a domestic violence clinic realizes he wants his own intake questions and different rules for different documents, and he asks to build them right away. The cold-start interview in Anthropic's legal-clinic plugin offers a command for this:

```
/legal-clinic:build-guide
```

It helps him author, in 5-10 minutes, a practice-area guide covering intake questions, per-document pedagogy overrides (how much the skills do for each document type) and review gates. The skill tells Claude not to interrupt the interview to run it inline. Claude notes his answer, finishes the profile first, and raises the guide as a next step once the interview closes. He can also do it later. Until then, the skills use the pedagogy default he picked and flag everything client-facing for his review.